**Q: Hi! I'm brainstorming integrations for a Claude API side project and want a much bigger pool of MCP servers to browse. Got a link?**

Try the GitHub repository `modelcontextprotocol/servers`:

https://github.com/modelcontextprotocol/servers

You can find hundreds more MCP servers there, beyond the examples in Anthropic's documentation on remote MCP servers. Those examples are third-party services that provide remote access to services and tools through the MCP protocol, and developers connect to them with the Anthropic MCP connector API.

When you settle on a remote MCP server, review its security practices and terms, and connect only if you trust it. Then read its documentation, get the necessary authentication credentials, and follow the connection instructions from the company that provides it.